A lookup table keyed on agent ID and version won't cover every thread of a dynamic workflow run in Claude Managed Agents (beta). Some workflows define their own agents, and the `agent` field on those threads has no `id`, `version` or `multiagent`. What a client can display is the `name`, `description` and `system` assigned by the workflow, along with other fields that reflect what the agent runs with. Such an agent is recognized by `agent.type` being `"inline"`.